**Q: I counted the file numbers in the Claude Code Migration Kit, 00 to 06, and got seven prompts. Did I get that right?**

The count is eight. The `prompts/` directory of the Claude Code Migration Kit holds eight paste-ready prompts, meaning text you paste into Claude Code with any placeholders filled. Two of them share the number 00, which explains the extra one. `prompts/00-feasibility.md` produces a read-only report on whether to migrate at all, and `prompts/00b-judge-setup.md` builds a portable parity harness for cases where your tests import internals of the old language. Prompts 01 through 06 follow, worked in order, one gate at a time. The last, `prompts/06-post-parity.md`, burns down the deferred `BUG(port)`, `TODO(port)` and `PERF(port)` markers.